Custom tools in Claude Managed Agents are tools that the client executes itself. Their definition has this shape:

```
{"type":"custom", name, description, input_schema}
```

A call runs in four steps. The agent emits `agent.custom_tool_use`, the session goes idle with `requires_action`, the client runs the tool, and the client sends back `user.custom_tool_result` carrying the `custom_tool_use_id`. MCP tools are added differently, through `{"type":"mcp_toolset","mcp_server_name":"…"}`, which refers to an entry in the agent's `mcp_servers`.